**I'm new to this stack. Our Claude Enterprise MCP tunnel's server certificate has expired. Is there anything to sort out before I kick off the renewal?**

Check two things. On Docker Compose, see whether the whole `data/` directory has been lost. Docker may signal this with `bind source path does not exist`. If it's gone, create the data directory again before anything else.

Then, when the setup component is what issues your certificate, look at how the most recent setup run ended. A failed run has to be finished first, so run setup again. After that, run the renewal itself, either in the cluster or on the first Docker Compose host.